"Web: Joining Meeting Timeout / Browser Restriction" is a troubleshooting reference for the Zoom Meeting SDK on the web. It ships inside the Zoom plugin for Claude, a partner-built plugin in Anthropic's knowledge-work-plugins GitHub repository, at `partner-built/zoom-plugin/skills/meeting-sdk/web/references/web-timeout-browser-restriction.md`. The reference deals with meeting joins that time out and with browser access to Zoom that an organization has restricted. It lists reported error messages, quick questions to ask, common root causes and four debug steps.